How much an inline MCP App in Claude must rely on `hostContext.safeAreaInsets`, the pixel values marking the region users can interact with, depends on whether a card surrounds it. A bordered card has padding of its own that takes up most of those insets. Without the card, content reaches the edges and the host adds no padding, so respecting the insets becomes essential. This second state is borderless mode, controlled by `_meta.ui.prefersBorder`.